An appended `role: "system"` message does two things in a running Claude API conversation. It speaks with system-prompt authority, so a change delivered in it is as strong as re-rendering the top-level `system` prompt. It also joins the record against which later `thinking` blocks are checked on preserved-thinking models such as Claude Fable 5.2 and Opus 5.5+. Since it is added at the end and alters nothing already sent, no existing thinking block is invalidated. Once sent, the message has to be persisted with the transcript and replayed unchanged.